# Handover note: the scheduled reader for flagged messages (Python, Claude Platform)

You are taking over the job that reads the messages flagged in our Safety Cases, the cases that Anthropic sends us to investigate. It calls the Safety Cases API, which is in beta under the Compliance API.

**Authentication.** No one signs in for this job. It uses Workload Identity Federation: a federation rule, created in the Claude Console, grants the `flagged_messages:read` scope and matches exactly one workload identity, the job's own. The service account attached to that rule holds the admin role, which the rule needs. If you rebuild the rule, keep all three properties.

**Environment.** The Python client is built with no arguments, since the SDK finds the token through the federation settings. Keep `ANTHROPIC_API_KEY` and `ANTHROPIC_AUTH_TOKEN` unset in the job's environment, along with any other variable that overrides the token.

**The read itself.**

```python
import anthropic

client = anthropic.Anthropic()


def save_message(item_id):
    item = client.beta.compliance.review.items.retrieve(item_id)
    with open(f"{item_id}.json", "w") as f:
        f.write(item.to_json())


save_message("msg_01XFDUDYJgAACzvnptvVoYEL")
```

`retrieve` takes the message's `item_id`, and `to_json()` turns the result into JSON for storage.

**Timing.** Please don't postpone reads to a weekly batch or wait for an analyst to pick up the Safety Case. Flagged messages expire. The `content_expires_at` value in each result falls at most 28 days after the message's `created_at`, leaving the Safety Case open doesn't move it, and access can end earlier than the time shown. The job therefore saves each message when its Safety Case arrives.